Half the bars on Mateo's internal dashboard are labelled with strings nobody recognizes. He is a data engineer, and he has started keeping a hand-edited lookup sheet that maps those strings to tool names.

The sheet is mostly unnecessary. In results from the beta Get Connector Usage endpoint (Claude Enterprise plan, API key with the `read:analytics` scope), some rows carry an opaque connector id in `connector_name`. For those rows, `connector_display_name` holds a human-readable name, resolved at request time from the organization's connectors, including ones since removed. It can be null, for instance when the id cannot be resolved. Mateo labels bars with the display name and keeps `connector_name` as the key, since it remains the stable key for sorting and pagination. The `connector_name` filter also matches these rows by display name:

```bash
curl -G https://api.anthropic.com/v1/organizations/analytics/connectors \
    --data-urlencode 'date=2026-09-15' \
    --data-urlencode 'filter[]=connector_name:Fleet Tracker' \
    -H "Authorization: Bearer $ANTHROPIC_API_KEY"
```